**Budgeting breakpoints when tools are added mid-conversation**

Each Claude Messages API request has a limited number of prompt cache breakpoints, and one placed at a tool defined in a system message spends from that same allowance. An application near the limit should count it alongside its other breakpoints. Two more rules apply in the `inline-tools-2026-09-15` beta. The marker appears once, on the `tool_addition` block or inside its `definition`, and deferred definitions can't hold it. The field that marks the breakpoint is `cache_control`.